**Question:** Some of our SSH Code sessions are well past retention plus a week and still exist. Why? And if I keep a background command running, does the session live forever?

**Answer:** Under `codeSessionRetentionIncludeSshAndWsl` (Claude Desktop 18.19841.0 or later), Claude Desktop on third-party (3P) holds off deleting in a few cases. In an SSH session, a background command or scheduled task that the app knows of postpones deletion, as does a message still waiting to be sent. A Claude Code process also postpones it when the app can't end that process, either because the host isn't connected or because the session is in WSL. None of this is permanent. The delay usually runs until the session has been idle for the `codeSessionRetentionDays` period plus 37 days, and at that point the app deletes the session regardless.